`clear_at: "next_user_message"` supports the cache-safe reminder pattern for Claude API tool loops: after each `tool_result` message, append a new one-turn `role: "system"` message and leave all earlier copies untouched. This needs the beta `mid-conversation-system-clear-at-2026-08-21` and a model and platform that support mid-conversation system messages. Without the beta, add the reminder as a `text` block after the `tool_result` blocks in that same user message, also retaining previous copies. Claude Sonnet 5.5 is an exception, since it can ignore either form when sent after every tool result.

```json
{"role": "system", "content": "Stay on the assigned task.", "clear_at": "next_user_message"}
```